**`/project --save` and `/project clear` in Claude Code**

`/project <id> --save`, run in the Claude Code terminal, keeps a claude.ai Project for usage reports in later sessions started in the same folder. Sessions in other folders of the repository can use it as well, and the command's confirmation says which ones do. `/project clear` stops using the Project. When the Project was saved, run the clearing form with `--save` from that same folder.

```text
/project <id> --save
/project clear
/project clear --save
```

The `/project` command requires v2.1.345 or later and is available on Enterprise plans, depending on data and compliance setup.